Running a user-invoked skill or a custom command from a script is possible in Claude Code when its name, preceded by a slash, comes at the very start of the prompt, as in `claude -p "/skill-name"`. Two groups are excluded from such non-interactive runs: skills that come from MCP servers, and built-in commands like `/login` that run only in the terminal interface. These rules describe command support in `-p` mode.